MCP Apps is a plugin listed on the Claude marketplace, and it carries the "Anthropic verified" label there. Its listing describes it as a "Claude Code skill for building MCP Apps with interactive UIs." The plugin's name matches the kind of thing it helps produce, namely MCP Apps that present an interactive user interface, and the skill is meant for use in Claude Code.